A film festival programmer has the submissions portal open and logged in. She then adds the portal's connector in Claude and picks **Continue with Claude**. Does the portal have to make her sign in a second time?

It doesn't. In signing in with Claude, a beta service, the connector's authorization server uses the first case that fits, and an existing login comes before the `idp_hint=claude` parameter that **Continue with Claude** adds. For a logged-in person, the server can skip to its permission screen, the page where she allows Claude to access her account. The developer can instead treat her as logged out. If she then signs in as someone else, the developer decides which account to use, logs her in to it and names it on the permission screen, without storing the new `sub` on the account that was already logged in.